**Compacting again in the Claude API**

Repeated compaction (beta header `compact-2026-09-04`, on models such as claude-opus-5-6) lets you summarize a conversation that already contains a compaction block while still keeping turns. The new block covers the old summary along with every message that follows it in the compaction request. Turns you leave out of that request aren't covered. They become the kept turns of the new block, meaning the turns you send after it on later requests.